**Q: How can I see which lots were hand-assigned to a disposal in TRES Finance?**

Those assignments are spec-ID rules, which name the acquisition lot used for a specific disposal. The tres-cost-basis skill in the TRES Finance plugin for Claude Code views them with the `costBasisSpecIdRule` query. Filter it with `outflowSubTransaction_In` to look at particular disposals. Each rule comes back with its `outflowSubTransaction`, `disposedLotSubTransaction`, `amountToDispose` and `priority`.

```graphql
query CostBasisSpecIdRules(
  $limit: Int,
  $offset: Int,
  $outflowSubTransaction_In: [String]
) {
  costBasisSpecIdRule(
    limit: $limit,
    offset: $offset,
    outflowSubTransaction_In: $outflowSubTransaction_In
  ) {
    totalCount
    results {
      id
      outflowSubTransaction {
        id
        amount
        timestamp
        asset { symbol }
        belongsTo { name }
      }
      disposedLotSubTransaction {
        id
        amount
        timestamp
      }
      amountToDispose
      priority
    }
  }
}
```